**Decision guide: which side of the Product Hunt plugin for Claude fits your goal?**

The Product Hunt plugin in the Claude marketplace serves people who are researching software and people who have something to share. The goals below point to one side or the other.

**You are choosing between software tools.** Use the research side. The plugin's listing says you can compare tools using community ratings and reviews.

**You want to look back at earlier leaderboards.** This is also research, since the listing includes browsing past leaderboards.

**You are looking into young companies.** The listing says the plugin can help you shortlist recent startups for investment research.

**You have built something new.** Turn to the sharing side. The plugin lets you share your work with the Product Hunt community by creating and managing launches directly from your assistant.

**You found someone else's tool that deserves attention.** The sharing side covers this case too. The listing asks, "Found a tool the world needs to know about?" and names hunts alongside launches as things you can create and manage from the assistant.

For the last two goals, six of the plugin's tools (its named functions) relate to launches: `start_launch`, `open_launch_editor`, `prepare_launch_asset`, `submit_launch`, `update_launch` and `list_my_launches`. Read by their names, they cover starting a launch, opening a launch editor, preparing a launch asset, submitting, updating, and listing your own launches.